Kofi is on his first week selling office furniture to hotels. He needs to get oriented, know what matters each morning, walk into calls prepared and not lose the follow-up afterward.

Four skills in the "Your day" group of Anthropic's Sales plugin, from the anthropics/knowledge-work-plugins repository, match those needs. `setup` is the first-run setup: it shows what's connected and what each tool unlocks, learns how the user writes, and renders a starter dashboard. `daily-briefing` gives a morning rundown of today's meetings with account context, deals closing soon, customer emails waiting and top actions. Before a meeting, `call-prep` produces a brief covering attendees, account history, prior call context, open opportunity status and discovery questions. Afterward, `call-summary` turns a transcript or call notes into a follow-up email draft, a team summary and proposed CRM updates.